**Q: Our request template always sets `fallbacks`. Now every retry that redeems a credit token fails. Related?**

Directly related. Fallback credit, in beta on Claude Platform under the `fallback-credit-2026-07-01` header, gives a refused request a token that a retry can redeem. That token can't be used on a request that also sets the `fallbacks` parameter. A retry with both returns a 400 `invalid_request_error`:

```text
fallback_credit_token: cannot be combined with `fallbacks`
```

Remove `fallbacks` from the retry. In practice, the code path that attaches the token should strip `fallbacks` from your template before sending, and the corrected retry needs to arrive before the token expires after 5 minutes.